Granting a Google Cloud IAM role to every Claude Tag agent in an organization at once uses a principal set, filled in with your project number, pool ID and organization ID:

```text
principalSet://iam.googleapis.com/projects/123456789/locations/global/workloadIdentityPools/claude/attribute.org/<your organization ID>
```

This depends on a mapping in the workload identity provider that is otherwise optional: `attribute.org` from `assertion.tenant`. Since the organization ID in a token's subject also appears in its `tenant` claim, the same mapping allows the condition `attribute.org == "<your organization ID>"`, equivalent to checking the subject prefix.